Every week Rafael, who looks after a nonprofit's internal documents, retypes roughly the same request asking Claude to turn a plain document into Markdown. He would like to write that request once on his team's server and give it a short name.

An MCP (Model Context Protocol) prompt fits, since it is a reusable set of messages that lives on the server and that clients invoke by name. The Claude Academy course on Claude with Google Cloud's Vertex AI has a Python example of this very task. In its MCP server, `@mcp.prompt` names a prompt "format", whose purpose is to rewrite a document in Markdown, and a function called `format_document` implements it. The two names differ: clients request the prompt as "format" and supply a `doc_id` argument to say which document to rewrite.